**`organizationAnnouncement`**

`organizationAnnouncement` was added to Claude Desktop in v5.1231.0 (2026-11-10) for third-party (3P) deployments. It holds a message from the organization, displayed either as a card on the start screen or as a dialog, which each person can close. Changing its `id` makes the message show again; if it has no `id`, changing its text does. All devices should be updated before the setting is put in a device profile.